Request-building code at a company serving Claude through Amazon Bedrock has to branch on whether the end customer uses Enterprise Frontier Safeguards (EFS). In the EFS branch, it names the customer's Bedrock project along with the linked profile. In the other branch, it names no project, and a retained request ends up stored and reviewed by Amazon. The customer still has to be identified to Anthropic in that second branch, and one value does it: the user profile ID, which the Messages API and `InvokeModel` take in the body as `user_profile_id`.